**The interactive explorer in the `ant` CLI**

The interactive explorer is a fold-and-search TUI (terminal user interface) in `ant`, the Claude API's command-line tool, built for browsing large responses. Arrow keys expand and collapse nodes, `/` searches, and `q` exits. List and retrieve commands open it by default when connected to a terminal, and `--format explore` opens it explicitly:

```bash
ant models list --format explore
```